**Our organization set a custom data retention period for Claude, so I assume the Excel and Word add-ins follow it. Correct?**

That assumption is mistaken. The Claude for Microsoft 365 add-ins (Excel, PowerPoint, Word, and Outlook) do not inherit custom data retention settings that your organization may have configured. Their inputs and outputs are deleted from Anthropic's backend within 30 days of being received or generated. There are exceptions to the 30-day deletion, and Anthropic outlines them in its privacy article "How long do you store my organization's data?" at privacy.claude.com.